**Five mistaken assumptions about Claude Managed Agents in Go, corrected**

Each claim below is false for the beta Managed Agents API of the Anthropic Go SDK.

**"Every custom tool call deserves an answer."** When the `evaluated_permission` of a call is `deny`, the application leaves it alone: no execution and no result. With `ask`, confirmation has to come before execution. The application reads this value ahead of any other handling.

**"A tool result is matched to its call by the tool's name."** The link is `CustomToolUseID`, which holds the ID of the `agent.custom_tool_use` event:

```go
&anthropic.BetaManagedAgentsUserCustomToolResultEventParams{
    CustomToolUseID: "sevt_abc123",
    Content: []anthropic.BetaManagedAgentsUserCustomToolResultEventParamsContentUnion{{
        OfText: &anthropic.BetaManagedAgentsTextBlockParam{Text: "All 42 tests passed."},
    }},
}
```

**"The preview accumulator only needs the deltas."** `anthropic.BetaManagedAgentsEventAccumulator` builds live previews of agent messages from streamed fragments. Its `Accumulate` method is meant to receive each event that the stream delivers, so `acc.Accumulate(event)` belongs before any filter on event kind.

**"Webhook handlers verify in one step and parse in another."** `client.Beta.Webhooks.Unwrap(rawBody, r.Header)` does both. Given the raw request body and the request headers, it verifies the signature with `ANTHROPIC_WEBHOOK_SIGNING_KEY`, parses the payload, and hands back an event and an error.

**"Uploading a file is enough to mount it."** `client.Beta.Files.Upload` is the first of two steps. It yields an object with an `ID`. To have the file mounted when a session is created, that ID is listed in the `Resources` field of the `anthropic.BetaSessionNewParams` passed to `client.Beta.Sessions.New`.